# Walkthrough: a floor-plan reader with forgiving tool lookup on Claude Sonnet 5.5

A contractor's app asks Claude Sonnet 5.5 to read dimensions from building plans, which are technical drawings.

**Step 1: add an image tool.** The crop tool recipe in the Claude cookbook (https://platform.claude.com/cookbook/multimodal-crop-tool) has a working tool definition. Suppose the app declares its tool as `Crop`.

**Step 2: pick the effort level.** Effort governs how much the model thinks. On technical drawings, crop, zoom and code-execution tools improve accuracy only at `high` or above, and the gain is greatest at `xhigh` and `max`. The app starts at `high`.

**Step 3: tolerate small naming slips.** Now and then Claude Sonnet 5.5 calls a declared tool with different letter case, so `crop` may arrive for `Crop`. This plain Python helper in the app's harness (the code that runs tool calls) resolves the name:

```python
def resolve_tool(called, declared):
    if called in declared:
        return called
    matches = [name for name in declared if name.lower() == called.lower()]
    return matches[0] if len(matches) == 1 else None
```

A single case-insensitive match is unambiguous, so the harness runs that tool.

**Step 4: answer the calls that aren't accepted.** When the helper returns `None`, or when a known parameter arrives under a slightly different name that the harness won't map, the run continues. The harness sends back a `tool_result` with `is_error: true`, and its text states the exact expected name, for example "The tool is named `Crop`." Claude Sonnet 5.5 usually repairs the call on the following turn.